**Interactive help on GitHub with visible progress**

For asking questions about code, getting interactive assistance, or requesting that a change be implemented, a developer benefits from seeing how far the work has gone. Tracking comments with progress checkboxes provide that view, and the same mode comes with full implementation capabilities. This combination belongs to Interactive Mode, or tag mode, in Claude Code Action, the GitHub action for PRs and issues. The action's Experimental Features page describes it, and that page warns that its features may change or be removed at any time.